No two unarchived service accounts can have the same name, and this rule affects forced replacements in the Anthropic Terraform provider. If the new account is created while the old one is still unarchived, a matching name makes the creation fail. That ordering occurs when the service account has `create_before_destroy`. In the apply that performs the replacement, give the incoming account a `name` that differs from the outgoing account's.